**Custom classifiers limited to `advisory`**

Some custom classifiers in Claude Approvals must not have their results read by a rule. This covers any classifier with `reviewers` or `labels` in its `tools`, and any with an input that lacks `merge`. List one of these in `.claude/approvals.yml` under the `advisory` key of an enforced rule that has no `if` condition. Should a rule read the result anyway, pull requests under a directory's policy file can get a check reading **Cannot evaluate: classifier outside advisory**.